**Q: If I don't name any comparable companies, how does the S&P Global M&A tear sheet choose peers for trading comps?**

Claude finds them itself. Under the IB/M&A reference of the tear-sheet skill in S&P Global's plugin (anthropics/financial-services), Claude uses the competitors tool to identify 3-5 public peers when the user supplies none. For each peer it pulls four metrics: EV/Revenue (NTM), EV/EBITDA (NTM), revenue growth % and EBITDA margin %. EV is enterprise value, and NTM means next twelve months, a forward-looking basis. If you do name comparable companies, Claude queries each of them instead, using a query of this form:

```
[Comp company] enterprise value EV/Revenue EV/EBITDA revenue growth EBITDA margin
```